Telling a built-in RBAC (role-based access control) Role from a custom one should not be done by elimination. More values of `type` may be added, so a role that is not `built_in` cannot be assumed to be `custom`. In the Anthropic Terraform provider, the distinction is reported through two nested read-only attributes, `built_in` and `custom`, which sit under the `source` attribute of the `anthropic_beta_rbac_role` data source.

```
source (Attributes)
  built_in (Attributes)
  custom   (Attributes)
```